**Back on Claude Code 2.1.157, was there any way to stop the word "workflow" in my prompt from kicking off a multi-agent run?**

Yes, that release offered two. A dynamic workflow is a run in which Claude orchestrates many background agents, and at the time the word "workflow" acted as its trigger keyword. Version 2.1.157 added a setting in `/config` named "Workflow keyword trigger" that stopped the word from triggering a run. It also changed backspace: pressed right after a workflow trigger keyword, the key dismissed the workflow request, the same as alt+w, and did not delete a character. Later, 2.1.160 renamed the trigger keyword from `workflow` to `ultracode`.